One lookup tool that fetches either a product or a supplier by ID is enough to try out reasoning between tool calls, known as interleaved thinking. Using the Anthropic Python SDK, define the tool and create a client:

```python
client = anthropic.Anthropic()

tool = {
    "name": "get_record",
    "description": "Get a product or supplier record by ID.",
    "input_schema": {
        "type": "object",
        "properties": {"id": {"type": "string"}},
        "required": ["id"],
    },
}
```

Next, call `client.messages.create` with that definition inside the `tools` list, plus `model="claude-opus-5-6"`, `max_tokens=16000` and `thinking={"type": "adaptive", "display": "summarized"}`. The tool is named `get_record`.